**Cash is tight this week and I have a stack of supplier bills. I've heard the Orla Finance Ai Recipes plugin lets me set a floor for my balance when working out what to pay. True?**

True. The orla-recipe-bills-due skill in the Orla Finance Ai Recipes plugin, listed on the Claude marketplace, deals with bills due this week and what can wait. It works out which supplier bills to pay now by weighing them against two figures: the cash on hand, and a minimum balance that you set yourself. It also identifies which bills can wait and what waiting costs according to the data. The plugin's listing says that no skill moves money without your yes, so payments depend on your agreement.